Thirteen Claude models can have their instructions or available tools changed partway through a conversation without losing the cached prefix. The Opus models are `claude-opus-4-8`, `claude-opus-5`, `claude-opus-5-5` and `claude-opus-5-6`. Sonnet contributes `claude-sonnet-5-5` and `claude-sonnet-5-6`, and Haiku contributes `claude-haiku-5-5`. The rest are `claude-fable-5`, `claude-fable-5-1`, `claude-fable-5-2`, `claude-mythos-5`, `claude-mythos-5-1` and `claude-mythos-5-2`. Adding instructions uses mid-conversation system messages, a stable feature. Adding or removing tools uses mid-conversation tool changes, which are still in beta and require a beta header.